Removing a group of asynchronous Claude requests takes one step or two, depending on the state of the job. If the batch has finished processing, it can be deleted directly, at any time. If it is in progress, cancellation has to come before deletion, and a cancellation may not apply right away. In both cases the Message Batches API performs the removal through this endpoint, with the batch's identifier in the path:

```
DELETE /v1/messages/batches/{batch_id}
```